A database-migration tool must emit one conversion script of about 250,000 tokens. Today it asks Claude Fable 5.2 for pieces and stitches them together, and the developer wonders whether some setting allows a single response.

Claude Fable 5.2's maximum output is 128K tokens, which is the limit on the synchronous Messages API. A higher ceiling of 300k output tokens exists on the Message Batches API, in beta, with this header value:

```text
output-300k-2026-03-24
```

The models that support it are Claude Opus 5.5, Opus 5, Opus 4.8, Opus 4.7, Opus 4.6, Sonnet 5.5, Sonnet 5, Sonnet 4.6, and Haiku 5.5. Claude Fable 5.2 is absent from that list, as are Claude Opus 5.6 and Claude Sonnet 5.6. The developer can keep splitting the script on Claude Fable 5.2, or submit it as a batch request to a listed model with the beta header.